**mcpdo connection client**

The mcpdo connection client connects to a Model Context Protocol server once and keeps the connection open between commands. That sets it apart from the MCP Inspector CLI client (`--cli`), which connects, makes a single request, and exits on every run. mcpdo is the better fit for running several commands against the same server, and for flows that span one session, such as tasks, subscriptions, and elicitation.